`claude --resume` can re-attach a running ultrareview in Claude Code after an account switch. Ultrareview is the research preview cloud code review started by `/code-review ultra`. When you sign in to a different Claude account after launching one, the review may still finish under the account that started it. Provided it is still running, sign back in as the original account and resume the conversation:

```bash
claude --resume
```